# Version reference: directory and hook permissions in Claude Code

Four permission behaviors in Claude Code depend on the installed version. Teams that run mixed versions can use this list to explain why two machines act differently.

**v2.1.246: configuration after `/cd`.** `/cd` moves a session to another primary working directory. Before this version, the destination's settings, hooks, MCP servers, and skills weren't applied until the session was resumed, and the trust prompt gave no list of what the directory's settings would activate.

**v2.1.314: blocking outside writes.** The key `permissions.blockWritesOutsideWorkingDirectories` needs this version or later. Set to `true`, it makes the `Write`, `Edit`, and `NotebookEdit` tools refuse to write outside the working directories in all permission modes, even `bypassPermissions`. Some of Claude Code's own files, such as plan files, are exempt. Shell commands, MCP tools, and programs run by hooks aren't covered, so limiting where shell commands write is a job for sandboxing.

**v2.1.326: trust before adding a folder.** On this version or later, adding a folder through `claude --add-dir` or `/add-dir` in an interactive terminal session triggers a request to trust it first, if your existing workspace trust doesn't cover that folder.

**v2.1.345: hook approvals in auto mode.** Auto mode is the mode where a classifier reviews actions. On this version or later, it disregards an `"allow"` that comes from a `PreToolUse` or `PermissionRequest` hook defined in a skill, command, or subagent. Those hooks retain the ability to deny calls, and for `AskUserQuestion` and `ExitPlanMode` an `"allow"` accompanied by `updatedInput` still works.